Requests with no token are already turned away by a wedding venue's calendar tool server, but its developer inherited the code and suspects that the token's contents are never really examined. Agents from a self-hosted Claude Managed Agents deployment will call this MCP server with access tokens obtained through workload authorization grants, the signed JWTs that the deployment trades at an OAuth authorization server.

Two requests test the suspicion. For the first, he takes a working token, swaps two letters near its end, and sends it. For the second, he sends a valid token that was issued for another audience. The server must answer `401` to each.

Any other answer means that the server isn't properly verifying or introspecting tokens before it acts. The operator's tests won't reveal this, since they try only the authorization server's `agent_id` and `scope` checks.